**Q: I started linking my bank from Claude Desktop and it kicked me out to my browser. Is that supposed to happen? And can I finish after dinner?**

The browser jump is expected. When you link a bank in Claude's Personal Finance (beta; Pro, Max, and Ultra plans; US only), the sign-in runs through Plaid, a network that connects apps to banks, and where it opens depends on the platform:

- **Web:** a new window
- **Claude Desktop:** your default browser
- **iOS:** inside the app
- **Android:** a browser tab

Don't leave it until later, though. Finish the Plaid steps within 10 minutes and go back to Claude right away. Afterward, transactions can take a few minutes to sync, so they may not appear immediately.